**I want to cap Claude's reasoning at an exact token count. Is `budget_tokens` the modern way to do that in the Claude API?**

It sets a fixed thinking budget, but it isn't the modern approach. `budget_tokens` is part of extended thinking, a deprecated setting for earlier Claude models, which you turn on by setting `thinking.type` to `"enabled"`. Its intended use is on models where adaptive thinking isn't available, such as Claude Haiku 4.5 and Claude Opus 4.5.

On models with adaptive thinking, you set `thinking.type` to `"adaptive"` and control depth with `output_config.effort` instead of a token count. Claude Opus 4.6 and Claude Sonnet 4.6 still accept a budget, though it's deprecated there, and Claude 4.7 and later models answer `"enabled"` with a 400 error.